**Sidecar files for binary payloads in eval traces**

A sidecar file is a separate file that holds an image or other binary payload from an eval run. Sidecars are used when hill-climbing a Claude-powered app, which means repeatedly running a fixed eval, changing the app and running again. Each case produces a trace file recording its transcript, and each non-text payload is written to a sidecar file instead of into that trace. Raw base64 and binary blobs stay out of the trace text for two reasons: they bloat the file, and they render as noise.